**Q: Coming from Python, where one `anthropic` install covered Microsoft Foundry. Now I'm writing a TypeScript app. Same deal, just grab the main SDK?**

TypeScript works differently: Claude in Microsoft Foundry has a dedicated npm package there, named `@anthropic-ai/foundry-sdk`. Install it with:

```bash
npm install @anthropic-ai/foundry-sdk
```

If your TypeScript app will authenticate with Microsoft Entra ID, it also needs the Azure Identity library, which is a separate install:

```bash
npm install @azure/identity
```

Your Python memory is correct, since Foundry support comes with the main package in that language. Anthropic's client SDKs support Foundry through a platform-specific package or client class, and the TypeScript SDK takes the package route.